**Recording Claude's first appearance in a Slack channel**

Organizations on Enterprise plans get a record of the moment Claude is first added to or used in a Slack channel. The record includes Slack IDs and is found in the Compliance API. Anthropic listed this addition in the changelog for Claude Code 2.1.340, among the entries labeled Claude Tag.